A QA engineer at a school district already has shell scripts that use xdotool to move the mouse in an aging enrollment program. He wants Claude to decide where to click, and he searches Anthropic's SDK for a built-in desktop driver to replace his scripts.

That piece is his to supply. For computer use, the Anthropic Python SDK (1.12.0 or later) and TypeScript SDK offer a beta class, the computer toolset, which he subclasses with one method per action, such as `screenshot` or `left_click`. Each method can be a single line that hands the work to a backend. The backend is his own wrapper, not part of the SDK, around whatever controls the desktop, such as a VNC client or xdotool. A minimal VNC example exists in Python and TypeScript and is a good place to start, though it isn't meant for production.